**Memo to a new teammate: picking a Claude model for fast mode**

You asked which model to use now that we want faster output from our drafting tool. Fast mode is Claude's opt-in, premium-priced setting for more output tokens per second, and the choice is narrower than it looks.

Pick the model on its merits first. Turning fast mode on changes the inference configuration and nothing about intelligence or capabilities, so Claude Mythos 5.2 at fast speed is still Claude Mythos 5.2. You are not trading quality for speed.

Then see whether the model has the feature. Claude Fable 5.2, Claude Mythos 5.2 and Claude Opus 5.5 have fast mode available. Claude Opus 5 has it in research preview. Claude Opus 5.6 has it on Claude Models on Google Cloud (Anthropic managed) and on Claude Models on Google Cloud (Google managed). Confirm the platforms for whichever model you choose.

Don't expect to gain capacity by splitting traffic between Claude Opus 5.5 and Claude Opus 5.6. On any platform where both models have fast mode, they count against one fast mode rate limit.

Model support alone is not enough on Microsoft Foundry. A deployment there errors on a `speed` value that it doesn't support. A `claude-opus-5-5` deployment refuses `"fast"` even though Claude Opus 5.5 has fast mode, so send requests to a `claude-opus-5-5-fast` deployment, without `speed`.

As for data handling, fast mode is eligible for zero data retention (ZDR). It uses the same Messages API endpoint with faster inference, and ZDR holds regardless of the speed setting, though restrictions apply to Covered Models.